# How a host learns which UI belongs to a tool

When a host that supports MCP Apps calls a tool, it looks on that tool for a pointer to a `ui://` resource, fetches the resource and renders its HTML in a sandboxed frame. An MCP App is such a UI, displayed within a Claude conversation. In a JavaScript server the pointer goes in the tool's config, beside `title`, `description` and `inputSchema`. It is the `_meta.ui.resourceUri` field, and the tool carrying it is registered through `registerAppTool(server, 'roll_dice', config, handler)` from the 1.x MCP Apps SDK.

```js
const DICE_UI = 'ui://quickstart/dice';

// added to the config object passed to registerAppTool:
//   _meta: { ui: { resourceUri: DICE_UI } },
```